When a Claude Code plugin has one setting in your personal `~/.claude/settings.json` and another in a repository's committed `.claude/settings.json`, the repository's value is the one that applies there. Add a third setting for the same plugin in `.claude/settings.local.json`, and that one takes priority over the committed file. These three files correspond to user, project and local scope, so the rule reads: local overrides project, and project overrides user.